In a non-US matter, or one touching EU regulators, every in-house counsel communication should reach an attorney, marked 🟡 "flag for attorney review with jurisdiction note" and seen by a litigation specialist from that jurisdiction before anyone asserts privilege. The alternative tier, ✅ "confidently privileged, no flag", skips attorney review and is therefore unavailable for these documents. Even elsewhere, calling an in-house communication "confidently privileged" requires naming the privilege regime that governs it. Claude receives these instructions from the privilege-log-review skill in the litigation-legal plugin of Anthropic's claude-for-legal repository.